A parcel-locker startup is building a history tab for each plugin and asks whether feed entries can be linked to records it has pulled from the Plugins API of its Claude Enterprise organization.

Mostly they can: plugin, version and marketplace IDs in Compliance API Activity Feed events are the same IDs the Plugins API returns. Three cases need their own code:

1. `plugin_installation_preference_updated` identifies the plugin by `name` and `marketplace_id`, not `id`, so look it up by that pair.
2. `plugin_version` in `claude_plugin_security_scan_completed` is not a version ID, and no field of a plugin version corresponds to it, so do not match on it.
3. An event can name a marketplace that the API does not list, such as one holding plugins Anthropic publishes, so keep such rows when the lookup finds nothing.